A data-analysis notebook assistant alters its tool-selection setting on some turns while leaving the model, instructions and tools alone. Its developer checks why prompt cache reads dropped and finds no named culprit, only the type `unavailable`.

In cache diagnostics on the Claude API, a `cache_miss_reason` of type `unavailable` means diagnostic information was not available for that request. The request itself was processed normally. One case it includes is the notebook's: `model`, `system` and `tools` match the previous request, but another prompt-affecting parameter differs. Those parameters are `tool_choice`, `thinking`, `context_management`, `output_config`, `output_format` and the set of active `anthropic-beta` headers.

The type also appears in very long conversations when the divergence lies beyond the comparison horizon, the limit on how far the comparison reaches. For the notebook, the per-turn `tool_choice` change is the first thing to examine.